`id` identifies a Claude Academy enrollment, a member's record in one course, and survives changes to that record. An example value is `acen_01HXYZABCDEFGH`. The Admin API's `updated_at_gte` filter can hand back enrollments that haven't changed, so a Claude Enterprise organization (HIPAA readiness not enabled) compares results with earlier reads by `id`. In Python:

```python
client = anthropic.Anthropic()
stored = {}  # enrollments from earlier runs, keyed by id

for enrollment in client.organization.academy.enrollments.list(
    updated_at_gte="2026-10-08T18:04:10.250000Z",
    order_by="updated_at",
    order="asc",
    limit=1000,
):
    stored[enrollment.id] = enrollment
```